Mode 4, titled "What's blocking", is the reporting mode of the closing-checklist skill in the corporate-legal plugin of Anthropic's claude-for-legal repository. It produces a "Closing Checklist Status" report headed with the deal code and date. The report gives the target close date with the number of days out, and item counts: total, done, in progress and not started. Items are then sorted into four sections: 🔴 Blocking and at risk, 🟡 Blocking, on track, ✅ Complete, and Not blocking (post-closing, informational).